**Why 15 days, and from when? Asking about the placeholder wait in the Compliance API Security posture daily check.**

Fifteen days is the reach of the Activity Feed daily re-read, which picks up late activities. For decision-table rows 10 and 11, you read the feed again, then store and flag a placeholder (a stand-in record for what your store lacks) only if nothing arrives in that time.

The clock starts at a different point for each row:

- **Row 10**, where the response shows an attestation and the activity is missing: count from `attested_at`.
- **Row 11**, where `status` is `failed`, `current_value` is `null`, and your store lacks a `control_failed` attestation: count from the first run that shows the `status`.

Your first run for an organization is exempt: store the placeholder at once, with no review.